At a wind-farm maintenance company, a script gives everyone in the staff database a role in the Claude Console organization based on job title. It never made an exception for admins. Its attempts to change their roles always failed, so the missing exception went unnoticed.

Those failures can no longer be relied on. On January 7, 2027, the Admin API became able to manage admins in most Claude Console organizations. Requests to remove an admin or change an admin's role used to fail and can now succeed. A script that syncs members from another system may therefore remove or reassign admins that it previously couldn't touch.

Before the next run, the developer should check exactly what the script sends for each admin, covering both removals and role changes, and correct any request that the company doesn't actually intend.